**Q: I figured Anthropic's guide to setting up Claude for Government securely would be locked behind an NDA. Is it?**

No. With the July 7, 2026 launch of Claude Code and Claude Cowork in Claude for Government Desktop, Anthropic said it was publishing its FedRAMP Secure Configuration Guide as a public-facing document. Customers can use the guide to configure their Claude for Government product in a secure manner, and Anthropic directed it to security teams evaluating the desktop deployment. The documents that Anthropic did place under NDA (non-disclosure agreement) are different ones: the formal change notification and the penetration-test summary, both available through Anthropic's trust center.